**Q: Can I avoid the beta label on multi-agent workflows by picking a different Claude model for my agent?**

No. In Claude Managed Agents, dynamic workflows are in beta on every model, so switching models doesn't change the status. An agent on `claude-opus-5-6`, `claude-sonnet-5` or `claude-haiku-4-5-20251001` gets the same beta feature.

Dynamic workflows is the feature that lets an agent write workflows and start runs. A workflow is a program that runs many agents and combines what they return, and a workflow run is one execution of it. You turn the feature on or off with the `workflows` setting in the agent's `multiagent` block, and whichever model you choose, you need the beta header `managed-agents-2026-04-01`.